**Comparison: Sections 6.3 and 6.4 of a generated protocol**

Two neighbouring parts of a protocol drafted with the clinical-trial-protocol skill (Anthropic's anthropics/healthcare repository) differ in length, subject and structure.

| | Section 6.3 | Section 6.4 |
|---|---|---|
| Title | Preparation/Handling/Storage/Accountability | Measures to Minimize Bias: Randomization and Blinding |
| Target length | 100 lines | 50 lines |
| Organized by | Six topics | Trial design |
| Parts | Acquisition, storage requirements, preparation instructions, handling precautions, dispensing and accountability, expiration and stability | Randomized, blinded, open-label |

Section 6.3 concerns the product. Under acquisition, Claude is asked how it is obtained (sponsor, commercial purchase or pharmacy procurement), whether shipping needs temperature control or special handling, and how the pharmacy verifies receipt. Some items are conditional. Cytotoxic precautions, namely NIOSH guidelines, closed-system transfer devices, double gloves and gown, are written only where applicable. The handling topic also takes in biohazards such as bloodborne pathogens, personnel training, and spill management through kits, cleanup and reporting.

Section 6.4 concerns the fairness of the comparison, and its content branches on the design. An open-label trial, one run without blinding, must defend that choice. The reasons the skill suggests are regulatory precedent for the indication, an objective endpoint not susceptible to bias, or infeasible blinding, as when a device is tested against medical therapy. Such a trial also describes how blinded outcome assessment and blinded data analysis reduce bias.

Both sections belong to a preliminary protocol that has no FDA or IRB approval.